Standard tool use pricing covers Claude's computer use tool, and several kinds of content count toward it. Screenshot and zoom images returned in tool results are billed as image input. Tool execution results returned to Claude consume tokens too. If the bash or text editor tools run alongside computer use, they bring token costs of their own. For the exact count on a request, read the response `usage`; for an estimate ahead of time, call the token counting endpoint.